# Is Baton working? Questions and answers

**What should a session with the Baton plugin look like?**
When Baton's hooks are running, a Claude Code session begins on the board, which shows what is whose move. Naming a task in a message brings up that task's record. A turn that leaves the session's work unrecorded is handed back.

**Why do none of these things happen in a claude.ai chat?**
Baton's hooks do not load in a claude.ai chat. The plugin runs in Claude Code: in the terminal, in the IDE, or in the desktop app's Code tab.

**Which hooks are involved?**
Baton has four local hooks, meaning parts of the plugin that run at given moments in a session. SessionStart runs when a session starts, UserPromptSubmit runs when a prompt is submitted, and Stop runs when Claude finishes responding. The fourth is PostToolBatch. Together they maintain Baton's structure, in which every task is a folder with a logbook.

**Baton is installed. Does that prove the hooks run?**
Installation and running hooks are separate things to check. The plugin includes a skill called baton-doctor whose job is to check that the hooks actually run on the machine, not only that Baton is installed.

**What does baton-doctor show, and when is it used?**
It shows when each hook last ran. It is meant for cases such as a user asking whether Baton is working.